**Stop reason `max_tokens` and a half-written tool parameter**

A stop reason of `max_tokens` on a streamed Claude Messages API response warns that output ended at the token limit, possibly in the middle of a tool parameter. The string accumulated from the `partial_json` fragments may then be incomplete. The application checks the stop reason and chooses between two responses: send the request again with a higher `max_tokens` value, or repair the partial input that it already has. Guarding the JSON parse remains necessary, since a parameter that was cut off may not parse.